To reclaim unused seats, a retailer's script lists employees with no recent Claude activity. It keeps sparing people who have been on leave for months, because memory events carry their names.

Those events may come from Anthropic's bulk migration off the legacy memory experience. In the Compliance API Activity Feed, each activity has an actor, and migration activities used to have a `user_actor` for the user who owns the memory. On September 28, 2026, the feed began recording a `system_actor` on them, with `service` set to `memory-migration`.

For newer records, the script can skip any memory activity whose `system_actor` has that `service` value. Older records need more caution: activities already recorded were not relabeled, so earlier migration events still show the owner as `user_actor`. A memory activity from before the change is not proof that the employee did anything.